Artifacts are the outputs a person creates with Claude: a document, a deck, a design, a dashboard or a prototype. An artifact takes shape in a dedicated window alongside the conversation, ready to use and refine, so the result isn't buried in the chat as a long block of code or text. Claude creates an artifact when the request is for something that stands on its own, meaning work the person will want to edit, reuse or share rather than read once. To make sure Claude produces one, say "Create this as an artifact."